Tomás maintains data-cleaning scripts for a public health office and prefers a desktop window to a terminal. Yesterday he was halfway through a fix with Claude, which was writing and running code for him. Today he can't pick that session back up.

In Claude for Government, this capability comes from the **Code in Claude Desktop** setting, found under **Product availability** on the **Config** page in the admin portal. It lets members use Claude Code inside Claude Desktop to write and run code, and it is on by default. Without it, members cannot continue their existing Code sessions, so Tomás should ask his tenant administrator or organization owner whether it was turned off.

He should name the setting precisely. A separate setting called **Claude Code** makes the Claude Code command-line tool available, and that one is off by default.